`inference.gateway.format` tells a self-hosted Claude Managed Agents server which request format your model gateway accepts. It goes together with `inference.provider: gateway` and has three values. `anthropic-messages` is for a gateway that takes Claude API requests but uses short-lived tokens, a credential in another header, or its own model IDs. `bedrock-invoke` is for Amazon Bedrock's InvokeModel format. `vertex-raw-predict` is for the `rawPredict` format of Claude Models on Google Cloud (Google managed).